**Turning a Python function into a tool for Claude**

Claude learns about a tool from its metadata. In the Anthropic Python SDK, that metadata can come straight from an ordinary function: its arguments and docstring are extracted and handed to Claude. In the example below, the docstring about retrieving the next ticket is part of what Claude receives.

```python
from anthropic import beta_tool

@beta_tool
def get_next_ticket() -> dict:
    """Retrieve the next unprocessed support ticket from the queue."""
    ...
```

The decorator doing the extraction is `beta_tool`, used this way in the Claude Cookbook's compaction recipe of November 24, 2025.